Starter templates at a robotics company include two configuration files, one naming `claude-mythos-5-1` and the other naming `claude-mythos-5`. A developer beginning a new tool for reviewing motion-control code is about to copy one of them unchanged.

Both IDs are valid on Claude Platform. Claude Mythos 5.1 is the previous version and Claude Mythos 5 is the older version, and both are still served. Neither is preferred for new work, though, and their preferred alternatives differ.

In place of Mythos 5.1, the choice is Claude Mythos 5.2, `claude-mythos-5-2`. That model is limited to verified organizations, and an organization that is not verified uses `claude-fable-5-2`. In place of Mythos 5, the choice is Claude Fable 5.2, `claude-fable-5-2`, which belongs to a different family. The developer updates the model ID in the copied template, while existing tools built on the two earlier Mythos IDs can keep running.